Say the first new object reaches your bucket at 14:00, following a test request with no sensitive content. Real traffic to that workspace can start at 14:10, because Enterprise Frontier Safeguards, a beta on Claude Platform on AWS, requires a 10-minute wait after that first object. The reasoning fails if a different workspace already sends data to the bucket, since the object doesn't show that your change took effect, and your Anthropic account team must be consulted first. The place to look is `safeguards-data/slab/` or `slab/` in the bucket chosen under **Sealed Safety Data storage**.